# Is the Novasol plugin for Claude the right fit for a travel request?

The Novasol plugin in the Claude marketplace searches holiday homes across Europe. Its listing presents NOVASOL as a help to travelers who want to discover holiday homes, holiday apartments and vacation destinations there. The listing also sets a firm limit: "This app covers self-catering holiday rental search only." Three questions settle whether a request falls inside that limit.

**Is the stay a self-catering holiday rental?** If it is, the plugin applies. Hotels and package holidays are not covered. Apartments need a closer look: holiday apartments are among the things NOVASOL helps travelers discover, but city apartments for short-term urban stays are excluded. Transport is outside the scope too, since neither flights nor car hire is covered.

**Is the destination in Europe?** By the listing's account, the search spans thousands of bookable holiday properties across 18 European countries, and it runs within a conversation with Claude.

**Is the aim to find a property, or something else?** Finding one is what the plugin does. It highlights standout properties so that the user can go straight to a property's card, where photos, full amenity lists and booking options can be seen. Seeing booking options is different from making a booking: the plugin does not cover any booking or payment action, even though the properties are described as bookable. A request for aggregate price statistics is also out of scope.